During a credential rotation, a customer-support tooling team cancels the old credential right after creating the new one. One worker, halfway through a ticket investigation, logs a `401` error and drops its job.

This is how self-hosted Claude Managed Agents treats a revoked environment key, the credential that a polling worker uses with the server. A worker that still uses such a key gets a `401` error and gives up the session it was serving.

The switch has to come before the revocation. Set the new key as `ANTHROPIC_ENVIRONMENT_KEY` for each process that polls, and restart that process. Work through every polling process, including any that are easy to forget. When no worker uses the old key anymore, revoke it with the admin CLI's `cma-server-admin revoke-key` command.